A board-game rules assistant sends a full rulebook with every question. Its two-person team has a calendar reminder to eyeball the bill once a quarter, and last quarter both of them forgot.

A standing check protects Claude API prompt caching better than a one-time look, because cache misses raise no error. One option is an integration test that sends an identical request twice and asserts that the second response read tokens from cache. In this Python sketch, `build_request` and `send` are the team's own helpers, and `send` returns the Claude SDK response:

```python
def test_second_request_hits_cache():
    request = build_request("Can I trade on another player's turn?")
    send(request)
    response = send(request)
    assert response.usage.cache_read_input_tokens > 0
```

The other option is ongoing monitoring of the response `usage` fields. Either one replaces the reminder and catches a prompt-assembly change that makes requests miss.